A label like `anthropic:unknown:<id>` in the Claude API's beta cost report (`/v1/organizations/analytics/cost`) comes from tag grouping. It appears in the `claude_apps` namespace when a value is not among the key's values; `<id>` is that value's ID, and plain `anthropic:unknown` is used when no ID exists. Both can be filtered on. Tag results are a map from namespace to key to value, for instance `{"claude_project": {"cost_code": "CC4410"}}`, with null where usage lacks a value. Key matching ignores case, so returned casing may differ from the request's. This map is `group.tags`, present only when `group_by[]` includes a tag.